UI5 Modernization, a claude.com marketplace plugin for SAPUI5 and OpenUI5 applications, runs a five-phase workflow. Its listing names the areas that the workflow covers: test infrastructure, manifest and component configuration, module system globals, deprecated API replacements, and CSP (Content Security Policy) compliance. The result is an app upgraded to manifest version 2.0.0 with a minimum framework version of 1.136.0.